The file check sequence in Inference hooks (beta, Claude Enterprise) has six steps for a covered claude.ai upload:

1. The member attaches a file.
2. Anthropic checks the organization's size limit.
3. Anthropic reads the sensitivity labels.
4. Anthropic sends a request called a file frame, and the upload waits.
5. The organization's AI security server returns a verdict.
6. The upload proceeds or is refused.

The sequence holds with **Check files** and **Enforce verdicts** on, outside shadow mode and inside the rollout percentage.